Neighbors report lost pets to a community board in rambling messages, and the TypeScript server must store species, color and whether a reward is offered. The project already validates its forms with Zod, yet Claude's replies still go through `JSON.parse` and an unchecked cast.

JSON outputs, one half of structured outputs on the Claude API, can run on that same kind of schema. The SDK helper `zodOutputFormat()` wraps it, and the result goes to `client.messages.parse()` as `output_config.format`:

```typescript
import { z } from "zod";
import { zodOutputFormat } from "@anthropic-ai/sdk/helpers/zod";

const LostPetSchema = z.object({
  species: z.string(),
  color: z.string(),
  reward_offered: z.boolean()
});

const client = new Anthropic();

const response = await client.messages.parse({
  model: "claude-opus-5-6",
  max_tokens: 1024,
  messages: [{ role: "user", content: report }],
  output_config: { format: zodOutputFormat(LostPetSchema) }
});

console.log(response.parsed_output);
```

The work is split in two. `zodOutputFormat()` transforms the schema, while `parse()` validates the reply and returns it in `parsed_output`, typed to match `LostPetSchema`.